A redacted thinking block holds Claude's reasoning in encrypted form and is returned when internal safety systems flag the extended thinking process. The developer can't read it. It remains useful, though: the block can be included in future conversation turns so that Claude doesn't lose context from its previous reasoning. This handling is described in the Claude Academy course "Claude with Google Cloud's Vertex AI".